**Q: I sell online and I'm new to all this. What would Shopify and TikTok let me do inside Claude for Small Business?**

Anthropic's announcement of new Claude for Small Business workflows and integrations includes partner statements on both. The statement about Shopify says merchants can see live sales and inventory, get a reorder drafted before a bestseller sells out, and turn the product catalog into next week's campaign.

According to the statement about TikTok, with TikTok business tools integrated, an owner can go "from an idea to a live TikTok campaign in one conversation" and understand what that campaign returned. Both descriptions are the partners' own claims about their integrations.